**Q: My understanding is that NBIM gave Claude to every single employee and didn't limit it to the investment analysts. Have I got that right?**

Yes. Norwegian Bank Investment Management (NBIM), which manages Norway's sovereign wealth fund, deployed Claude for Enterprise to all 700 of its employees, and it did so across laptops, phones and tablets. Anthropic's financial services guide to building autonomous AI agents lists this deployment as one piece of a multi-layered AI strategy. That strategy had two centers: organizational change management and technical integration. Company-wide access sat alongside other measures, such as mandatory staff training and integrations that connected Claude to NBIM's internal data sources.